Dispatchers for a ski-resort guest assistant post notices such as "Lift 4 is closed for wind" into running chats. A tidy-minded cleanup job deletes each notice once it is out of date, and rewords others to be shorter.

The notices themselves are harmless; the cleanup is the risk. Preserved thinking on the Claude API checks that the conversation before each replayed `thinking` block is unchanged. A mid-conversation `role: "system"` message is compatible with that check when it is left in place and replayed verbatim on later requests. The same holds for a turn-scoped message that has been cleared: it stays at its position in the history and is sent again exactly as before.

The developer should disable the cleanup for anything already sent. When Lift 4 reopens, the app appends a new `role: "system"` message saying so and leaves the old notice untouched.